An engineering manager is drafting a memo on AI systems that carry out whole programming jobs, and her director has asked how often such systems finish what they are given. She can cite a figure from JetBrains, the development-tool company that uses Claude in Amazon Bedrock and builds a coding agent called Junie. JetBrains' internal benchmarks reported 53%+ task completion success with Claude. Anthropic's customer case study on JetBrains said this result placed it among top-tier AI coding agents. In her memo, the manager should keep the plus sign in "53%+" and attribute the number to JetBrains' internal testing. The case study listed it with two other internal results against a popular frontier LLM: 19% better documentation generation and a 59% increase in user-driven refactoring success.